**I rebuild the assistant message by hand each time I send a tool result to Claude. What has to go in it?**

Everything Claude returned. In a Messages API tool loop, the assistant message that precedes your tool result should be Claude's previous response, whole, with any thinking blocks it contained. Picking out only the `tool_use` or `text` blocks leaves it incomplete.

The rule applies at every step because of interleaved thinking, which lets a model such as Claude Opus 5.6 reason between tool calls. Thinking blocks can appear in later responses of the loop as well as in the first. There is a caching effect too: with more thinking blocks sitting between tool results, dropping or clearing one invalidates more of the cache.